One endpoint and one signing secret serve an organization's AI security server for requests about prompts and for requests about files uploaded on claude.ai. The setting that governs an unanswered request, **Failure handling**, is common to both too. In Inference hooks, the first kind of request is a prompt check and the second is a file check, which is in beta for Claude Enterprise organizations.